After a rebrand, a release manager wants every bot in the company's Anthropic organization to carry the new product name. She assumes that editing one string in Terraform will relabel the existing identity.

It will not. On the `anthropic_service_account` resource of the Anthropic Terraform provider (public beta), `name` cannot be updated in place. Changing it replaces the resource, which means Terraform destroys the service account, a named non-human identity, and re-creates it. Destroying or replacing a service account archives it, and `deletion_protection`, which defaults to `true`, makes Terraform refuse the operation. If she still wants the new name, she first applies this with the old name unchanged:

```terraform
resource "anthropic_service_account" "example_service_account" {
  name                = "ci-deploy-bot"
  deletion_protection = false
}
```

Only after that apply does she edit `name` and apply again to carry out the replacement.